**Two ways a plugin skill runs**

Once the Claude Agent SDK has loaded a plugin, the skills inside it (capabilities the plugin adds to Claude Code) can start in either of two ways. Claude may invoke one on its own because it is relevant to the work at hand. A developer who wants a specific skill to run can instead call it explicitly, writing a slash, the plugin's name, a colon and the skill's name: `/plugin-name:skill-name`.